Access to a Claude project can track the membership of a group, with no need to invite people one by one. New group members gain access on their own, while departing members lose it unless some other route still grants it. If the group itself is deleted, its access to projects shared with it is removed. This capability is sharing a project with a group, a beta feature that needs an Enterprise plan.